Before any new runner is written, `/claude-api hillclimb` has the developer's codebase searched for an existing runner or wrapper for the eval. The one worth finding already persists, per case, the transcript, `model`, `usage` and grade for the Claude-powered app under test. The eval is then run once, which confirms that it works and reveals the shape of its output. A recent results file, if one is handy, can be used in place of that run.